**Q: As an admin I set `enforceAvailableModels` for Claude Code. Could a developer redirect the Default model by adding their own `modelOverrides` to a project?**

They can't. When `enforceAvailableModels` is set in managed settings, the enforced Default resolves through `modelOverrides` from managed settings only. `modelOverrides` maps Anthropic model IDs to provider-specific strings, and entries in user or project settings do not affect the enforced Default. Your own mapping does carry through: if the managed settings pin a version to an Amazon Bedrock inference profile ARN, Claude Code honors that mapping in the enforced Default. Put any routing that the Default should follow in managed settings.